**Remote Microsoft 365 connector: credentials Anthropic doesn't hold**

The remote Microsoft 365 connector for Claude Desktop on 3P is hosted by Anthropic, yet two kinds of credential never come into Anthropic's hands. One is the tenant's client secrets. The other is the user's refresh token, which lets the desktop app renew its token without prompting the user again. That refresh token stays encrypted on the user's device. What Anthropic's connector service does receive is the desktop's delegated access token on each request, and it doesn't persist that token beyond the request.